# Questions and Answers: Claude-Written Descriptions on Scribd

**What does Scribd, Inc. use Claude for?**
It uses Claude to generate high-quality metadata, meaning descriptive information like a document's description, for millions of documents that users have uploaded. The purpose is to improve how easily content is discovered and to drive engagement across the company's global platforms.

**Why do uploaders often leave this information out?**
Steve Neola, Senior Director of Product at Scribd, pointed out that someone uploading a document to Scribd or a deck to SlideShare has already finished the work of creating it. Adding titles, descriptions or categories is extra work on top of that.

**What changed once descriptions appeared on document pages?**
More viewers became subscribers. Neola reported: "We saw a 7% increase in the users who are viewing it that ultimately come to the site and then sign up and become subscribers." The figure is Scribd's own, given in Anthropic's case study of the company.

**Why would a description affect sign-ups?**
Neola's explanation was about context. "Having the content right there at first glance gives the user more context about the particular document versus having to read through the whole thing," he said.

**Were the descriptions used anywhere besides document pages?**
Yes. When Anthropic's case study was written, Scribd, Inc. had placed the Claude-generated descriptions in the recommendations on its homepage and had seen similar improvements there. Search results were the next step: the company was preparing that integration at the time.